Exploring how spending on ChatGPT Ads might play out does not have to involve paying anything or altering a campaign. One skill builds bounded, hypothetical spend scenarios with no payments initiated and no campaign settings changed. Within OpenAI Ads Optimizer by Automations.app, an independent plugin in the Claude marketplace, that skill is budget-pacing-scenario.